A 400 response was observed on the Claude API on 2026-12-16, with `prefix_mismatch_behavior` set to `"error"`, after a file was moved out of a conversation already under way. Removing a file or stored memory from `system` or from the opening message is an edit, and every thinking block produced earlier becomes invalid. For new conversations, an untrusted file that others can edit should never start in those places; it starts in the `tool_result` form.